**Q: We're a small team without a Kubernetes cluster, just a Linux server. Does that rule out running an MCP tunnel for Claude Enterprise?**

No, Kubernetes is one of two options. You can deploy an MCP tunnel in Claude Enterprise with Helm on Kubernetes, or with Docker Compose on a Linux host. The second fits your setup, and Anthropic publishes a reference Docker Compose file, first released with 3.0.0 on December 15, 2026.

Both routes share the step of verifying the release before you deploy. They differ in how you identify the installed release afterward: Docker Compose users check the image digests in the deployment directory's `.env` file, and an install made with `helm` shows its chart version through `helm list -n mcp-tunnel`. The 3.0.0 images are built for `linux/amd64` and `linux/arm64`.